An in-house lawyer looks after several overseas subsidiaries, where local firms handle the filings, and he notices they show no calculated due dates in his deadline report. That is intended. The entity-compliance skill in the corporate-legal plugin (anthropics/claude-for-legal) marks international entities with a local agent as `agent_managed: true` in the tracker, and its `--report` output lists them by country in a separate section:

```
🌐 AGENT-MANAGED ([N]):
  [Entity] / [Country] / [Filing type] — managed by [local agent]; confirm status directly
  [Entity] / [Country] — no local agent recorded; add one with --update
```

For the first kind of line, he confirms the status directly with the named local agent. The second kind flags an entity with no local agent recorded, and he can add one by running `/corporate-legal:entity-compliance --update`.